At a research lab, Jonas maintains a pinned list of protocols and decisions that people have shared in the team channel. He updates it when he remembers, which means it is often weeks behind. Claude Tag, which brings Claude into a workspace's channels and threads, can take over that upkeep. Besides one-off replies, Claude can produce something it keeps current: a message, a file or chart, or an interactive page that it updates in place over time, so it stays current without anyone asking. This suits a digest, an index or a standing report. Jonas tags Claude in the channel and writes, "@Claude build an index of the protocols shared here and keep it current." The index is then revised where it stands.